A team that keeps editing a saved agent may want new Managed Agents (beta) sessions to stay on a version it has already tested. Passing only the ID string does not do that, since the bare string resolves to the latest version. The pinned reference `{type: "agent", id, version}` does. A third option, an `agent_with_overrides` object, changes fields for one session. All three are values of the `agent` parameter on session create.

```typescript
agent: { type: "agent", id: "agent_abc123", version: 3 }   // pinned
agent: "agent_abc123"                                      // latest version
```